`print_all_characteristics` is the open-ended tool in the Claude Cookbook's JSON extraction recipe (April 3, 2024, Python). Since its schema lists no properties, the prompt explains how to use it: the tool takes an arbitrary number of inputs, each key is a characteristic name and each value is that characteristic's value. Two sample pairs, `age: 28` and `eye_color: green`, illustrate the format.

```python
query = """Given a description of a character, your task is to extract all the characteristics of the character and print them using the print_all_characteristics tool.
The print_all_characteristics tool takes an arbitrary number of inputs where the key is the characteristic name and the value is the characteristic value (age: 28 or eye_color: green).
<description>
The man is tall, with a beard and a scar on his left cheek. He has a deep voice and wears a black leather jacket.
</description>
Now use the print_all_characteristics tool."""
```